# Decision Guide: Live Xero Connection or Exports?

The month-end-prep skill in Anthropic's Small Business plugin has a fallback path for closing a month when Xero is not connected or not authorised. These questions determine whether Claude should take that path and what it should request.

**Does any Xero entry work?**

If one does, Xero counts as connected and the fallback does not apply. The skill reserves the fallback for the case in which no Xero entry works.

**Is `small-business:xero` unauthorized while the owner has a live Xero connection of their own?**

This situation still counts as connected. The skill tells Claude to call the owner's entry instead of the unauthorized one. The governing rule is "One connector, two registrations" in the plugin's `shared/connector-neutrality.md`.

**No entry works. What should the owner export?**

Claude is to ask for two exports from Xero:

1. The **Profit and Loss** report for the month.
2. The **Account Transactions** report for the same period, with all accounts selected.

A single export is not enough, because one report does not contain the other.

**Do the two exports cover unreconciled bank lines?**

They do not. The Account Transactions report serves as the register on this path, but unreconciled lines are missing from it. An unreconciled line is money that moved through the bank without yet being matched to a bill, invoice, or spend/receive transaction, and the count of such lines is the skill's "needs attention" signal for Xero. Claude is therefore told to ask the owner for a third item: the unreconciled count shown on the bank reconciliation screen.

**What if the owner does not supply that count?**

The close packet should then say that the unreconciled count was not available.